Tomás, a platform engineer, set up an agent harness inside a stripped-down container. Nothing reported an error, yet none of the safeguards he had installed seemed to do anything. The agent kept working as if they were absent.

He was using the Claude Code config from Anthropic's repository anthropics/cwc-long-running-agents, and his container had no Python. The hooks in that config, which are the shell scripts in `.claude/hooks/`, require three tools: `bash`, `git` and `python3`. They parse JSON via python3, and without python3 they silently no-op, meaning they do nothing and give no warning.

That silence explains why Tomás saw no message pointing at the cause. His fix is to make sure that `bash`, `git` and `python3` are all available in the environment where Claude Code runs.